The first-party Claude API lists `inference_geo`, the data residency control for where inference runs, as available in both the Messages API and Managed Agents, with one identical set of models:

- Claude Fable 5.2, 5.1 and 5
- Claude Mythos 5.2, 5.1, 5 and Mythos Preview
- Claude Opus 5.6, 5.5, 5, 4.8, 4.7 and 4.6
- Claude Sonnet 5.6, 5.5, 5 and 4.6
- Claude Haiku 5.5

Older models do not support the parameter, and requests that include it return a 400 error.